Every month, a property manager's bookkeeper adds up the per-building Claude charges on a calculator and has nothing to compare the sum with. The developer wants an automatic check.

The Usage and Cost Analytics API supplies a control figure. Sending the cost request without the group-by values `claude_project_id` and `tags.claude_project[cost_code]` returns a single row that totals the whole range. In Python:

```python
import anthropic

client = anthropic.Anthropic()

rows = client.beta.organization.analytics.cost.list(
    starting_at="2026-11-01T00:00:00Z",
    ending_at="2026-12-01T00:00:00Z",
    limit=1000,
)
for row in rows:
    print(row.cost.amount)
```

The `amount` values from all rows of the grouped report, on every page, add up to that total, apart from rounding in the last few decimal places. Amounts are decimal strings in cents. A passing check doesn't make the month final, since past totals can still change. Grouping by project or project tag is in beta, for Claude Enterprise organizations with access to project tags.